# Worked example: following one work item through GitLab

This example traces a single piece of planned work through GitLab, using the claims that GitLab's Claude Marketplace listing makes about its Claude-powered agents. The listing describes AI assistance across the full SDLC (software development lifecycle), starting at planning and ending at deployment.

**Step 1: from plan to proposed change.** A developer picks up a work item, which is a unit of planned work. The listing says that work items can be turned into merge requests, or proposed code changes, in minutes.

**Step 2: context for the agent.** The agent needs to know about the project it is changing. GitLab Orbit is the component that maps a team's code, work items, pipelines and deployments. With that map, the listing says, agents act on "real lifecycle context instead of guesswork", and the claimed result is less rework.

**Step 3: review.** The merge request goes to code review. GitLab advertises inline code reviews at scale. It also says that AI support on merge requests and code review gives teams more context about a change and helps them catch issues earlier, ahead of release.

**Step 4: a pipeline fails.** Suppose that the pipeline, the automated run attached to the change, fails. Diagnosing and fixing failed pipelines is among the tasks that the listing says the AI assistance covers.

**Throughout.** The listing says that teams can connect GitLab with Claude-powered agents so that developers stay productive without leaving their existing workflow, working in the tools that their teams already use.